# Review comments on a team runbook for Claude Code's 32MB error

**Draft under review**

```text
If Claude Code says "Request too large":
1. Read the MB breakdown in the message.
2. Always run /compact.
3. Paste the log file again.
```

**Comment on step 1.** Our traffic goes through a gateway, so nobody on that path will see a breakdown. Claude Code measures the conversation, and words the error by whether recovery can work, when the request went straight to the Claude API and the API itself rejected it. A proxy, gateway, or cloud provider yields the general message: `Request too large (max 32MB). Accumulated images and attachments in the conversation pushed the request over the limit. Run /compact, or double press esc to go back and remove attachments.`

**Comment on step 2.** Please remove "Always". Anyone on a direct connection may get `Request too large for the API's 32MB request limit`, which means the messages alone are too big. That error states `compacting cannot make it fit`, and Claude Code doesn't retry. The fix there is pressing Esc twice to step back past the turn that added the large content, or `/clear`. For non-interactive runs, the message says to reduce the input or start a new session.

**Comment on step 3.** Reference the log by path. Claude can read a large file in chunks that way.

**Missing: a version caveat.** Before v2.1.229, Claude Code showed attachment advice on every rejection, even when compacting couldn't help. Before v2.1.212, conversations with enough accumulated images failed each turn with `Request too large (max 32MB). Double press esc to go back and try with a smaller file.`